Five years for the agreement and seven more for the confidentiality duties struck a partnerships associate at a publishing house as long, though not outrageous. She needs to know whether that sinks the deal paperwork or just needs a second look.

Under the `triage-nda` skill in Anthropic's legal plugin, Claude rates an NDA (non-disclosure agreement) YELLOW, meaning counsel review needed, when it is not fundamentally problematic but has one or more listed issues. A term longer than standard but within market range is one, and the skill's own examples are 5 years for the agreement term and 7 years for survival, the period obligations last after termination.

Other triggers include a definition of confidential information that is broader than preferred but not unreasonable, one missing standard carveout (an exclusion from confidentiality) that could be added without difficulty, and a residuals clause narrowly scoped to unaided memory.